Asset Balances, API type `RAW_BALANCES`, is a TRES Finance balance report that the TRES Finance report catalog describes as the source of truth for current balances. What it shows matches the Assets UI. The Excel export has six tabs: By Asset, By Wallet, By Platform, By Position, Cost Basis and raw_data, the first five being pivot tabs that slice the balances from different angles.